**Q: A teammate's Python SDK code never mentions `anthropic-version`, yet I'm told my hand-rolled client for the Claude Enterprise Plugins API has to send it. Who's right?**

Both of you. The SDK and the `ant` CLI add the `anthropic-version` header on the caller's behalf, which is why your teammate never writes it. A client that uses neither tool sends these on each request, with the Enterprise Admin API key as the `x-api-key` value:

```http
x-api-key: <your Enterprise Admin API key>
anthropic-version: 2026-10-21
```

Whenever the request has a JSON body, add one more:

```http
content-type: application/json
```